`enable_lid` is the Language Identification (LID) switch in the Zoom RTMS transcript media handshake. Setting it to `false` locks the transcript to `src_language` instead of auto-switching. The Zoom Plugin's RTMS reference sends it inside `media_params.transcript` of a `msg_type` 3 message with `media_type: 8` (TRANSCRIPT):

```javascript
mediaWs.send(JSON.stringify({
  msg_type: 3,
  protocol_version: 1,
  meeting_uuid: idValue,
  rtms_stream_id: streamId,
  signature,
  media_type: 8, // TRANSCRIPT
  media_params: {
    transcript: {
      content_type: 5,   // TEXT
      src_language: 9,   // English
      enable_lid: false  // Lock to src_language instead of auto-switching
    }
  }
}));
```